`allowed_values_type` is an optional field on the `claude_project_tag_key_updated` activity returned by the Compliance API activity feed, `GET /v1/compliance/activities`. It reports which values a Claude project tag key (a label such as a cost code) accepts after the change. The value `"any"` means a value need not be on the key's list, `"list"` means the key accepts only values from its list, and `"unspecified"` is the third possible value. The field is present only when the activity's `action` is `"allowed_values_changed"`.

```json
{
  "type": "claude_project_tag_key_updated",
  "action": "allowed_values_changed",
  "allowed_values_type": "list"
}
```

The excerpt omits the activity's other fields.